**Q: We're moving our CI to a different OIDC provider. I figured I'd just update our existing Claude API federation rule with the new issuer's ID. That works, right?**

It doesn't. `issuer_id` is immutable, so the beta Update Federation Rule endpoint (`POST /v1/organizations/federation_rules/{federation_rule_id}`) cannot change it, and it is not among the endpoint's body parameters. An update can change other parts of the rule, such as `name`, `description`, `match` and `target`, but the rule keeps its issuer.

The rule object in the 200 response identifies that issuer in two fields, `issuer_id` and `issuer_name`, shown here with placeholder values:

```json
{
  "issuer_id": "issuer_id",
  "issuer_name": "issuer_name"
}
```

Reading those two fields tells you which issuer a given rule is bound to.